**Changing many issues at once in Canopy**

Five fields can be updated across a group of issues in one action: assignee, priority, labels, sprint and status. The group is built by ticking checkboxes, using Cmd+click or choosing to select everything visible. Deleting the group is also possible, but it requires confirmation. These capabilities are the bulk operations specified for Canopy, a JIRA-like project management app, in `prompts/canopy/BUILD_PLAN.md`, the build plan in the archived Anthropic repository `riv2025-long-horizon-coding-agent-demo`.